A test engineer named Tomasz wants to call a protected MCP server by hand, with no client library in between, to see which tools it lists. He already holds an access token but isn't sure what else the request has to carry.

Under MCP protocol version 2026-07-28, an authenticated HTTP request looks like this:

```http
POST /mcp HTTP/1.1
Host: your-server.com
Authorization: Bearer eyJhbGciOiJSUzI1NiIs...
Content-Type: application/json
Accept: application/json, text/event-stream
MCP-Protocol-Version: 2026-07-28
Mcp-Method: tools/list

{
  "jsonrpc": "2.0",
  "id": 1,
  "method": "tools/list",
  "params": {
    "_meta": {
      "io.modelcontextprotocol/protocolVersion": "2026-07-28",
      "io.modelcontextprotocol/clientInfo": {
        "name": "ExampleClient",
        "version": "1.0.0"
      },
      "io.modelcontextprotocol/clientCapabilities": {}
    }
  }
}
```

The `Authorization` header carries the bearer token. `MCP-Protocol-Version` and `Mcp-Method` name the version and the method in the headers. In the JSON-RPC body, `params._meta` states the protocol version again, gives the client's `name` and `version` under `clientInfo`, and holds the client's capabilities, which are an empty object here. Tomasz swaps in his own host, token and client name.